**Q: Quick map, please. Which PHP SDK calls touch a Claude Managed Agents session's events, and what is each one for?**

Three methods on `$client->beta->sessions->events`, in the SDK's beta namespace, cover it. Each takes the session ID as its first argument.

- `streamStream($session->id, ...)` tails live events over server-sent events (SSE). It only delivers events that occur after it opens, and it needs a streaming Guzzle transporter because PHP's default buffered PSR-18 client never returns on this stream.
- `list($session->id)` returns past events. Iterate over them with `->pagingEachItem()`.
- `send($session->id, events: [...])` posts events to the session, such as a user message or a custom tool result.

```php
$client->beta->sessions->events->send(
    $session->id,
    events: [[
        'type' => 'user.message',
        'content' => [['type' => 'text', 'text' => 'Check the build script']],
    ]],
);
```